`anthropic.ToolSearchToolRegex20251119TypeToolSearchToolRegex20251119` is the enum value that goes in the `Type` field of `ToolSearchToolRegex20251119Param`, the regex tool-search tool in the Anthropic Go SDK. The long name repeats `ToolSearchToolRegex20251119` on each side of the word `Type`. It has to be written out, since the tool-search params use a string enum for `Type` instead of a `constant.*` type with a usable zero value.

```go
search := anthropic.ToolSearchToolRegex20251119Param{
    Type: anthropic.ToolSearchToolRegex20251119TypeToolSearchToolRegex20251119,
}
```